**I assumed every field on a Claude API user profile is optional, so I send nothing for the companies that purchase API access through us. Fine?**

Those companies are the one exception. An end customer that buys API access from you, for example through your gateway, needs `access_type` set to `passthrough`, and you have to send that value yourself. When `access_type` is left out, the user profile gets the default, `application`, which describes an end customer who uses your product. All other fields are optional.

With the Python SDK:

```python
client = anthropic.Anthropic()

profile = client.user_profiles.create(
    access_type="passthrough",
    external_user_details={"reference_id": "cust-8f2a1c", "country": "US"},
)

print(profile.id)
```

For an end customer who uses your product, drop the `access_type` argument.